**The Azure half is done: what remains at Anthropic**

After an Azure Kubernetes Service (AKS) pod can obtain Microsoft Entra tokens, the Claude API still has no record to match them against. Three things must exist in the Anthropic organization: a registered federation issuer, a service account, and a federation rule. Their values can be sent to the Admin API, or a Claude Console wizard can walk through all three and create them. That wizard starts from **Connect workload** on the Workload identity page (`platform.claude.com/keys/workload-identity`), and the tile to select is **Microsoft Entra**.